**Exposing only GovCloud-mapped models**

Developers on a Claude apps gateway that uses Amazon Bedrock in AWS GovCloud (US) should see just the models you have mapped to `us-gov.` inference profiles, because the built-in catalog uses `us.` profiles. Each mapping is an `upstream_model` entry in the `models` block whose key is the upstream's name, and a Bedrock upstream without a `name` field is keyed as `bedrock`:

```yaml
    upstream_model:
      bedrock: us-gov.anthropic.claude-sonnet-5
```

The switch in `gateway.yaml` that limits exposure to the models you listed is `auto_include_builtin_models: false`.